**Tool Inventory: DeepL Plugin for Claude**

The Claude marketplace listing for the DeepL plugin names 14 tools. In alphabetical order, as listed, they are `correct-text`, `download-document`, `get-custom-instruction`, `get-document-status`, `get-glossary-dictionary-entries`, `get-glossary-info`, `get-source-languages`, `get-style-rule`, `get-target-languages`, `list-glossaries`, `list-style-rules`, `rephrase-text`, `translate-text`, and `upload-document`.

Sorting the names by subject produces five groups, which are easier to remember than one alphabetical run.

- **Text (3 tools):** `translate-text`, `rephrase-text`, `correct-text`
- **Documents (3 tools):** `upload-document`, `get-document-status`, `download-document`
- **Glossaries (3 tools):** `list-glossaries`, `get-glossary-info`, `get-glossary-dictionary-entries`
- **Styles and instructions (3 tools):** `list-style-rules`, `get-style-rule`, `get-custom-instruction`
- **Language lookup (2 tools):** `get-source-languages`, `get-target-languages`

Four groups of three and one group of two account for all 14 tools.

The names follow a verb-first pattern. Seven begin with `get-`, and two begin with `list-`: `list-glossaries` and `list-style-rules`. The remaining five start with a distinct action word, namely `correct`, `download`, `rephrase`, `translate`, and `upload`. All three text tools end in `-text`. Among the document tools, `upload-document` and `download-document` end in `-document`, while `get-document-status` is the only one of the three that starts with `get-`. The language lookup group is a pair, with one tool named for source languages and one named for target languages.